On Monday morning, a game developer reopens his project and wants the conversation from Friday in which Claude explained a physics bug. He also suspects that a task he started earlier is still going.

The Claude Code extension for VS Code keeps both within reach. It adds a sessions list that shows past and running conversations for the folder he has open. He opens that list by clicking the Claude icon in VS Code's Activity Bar, and there he can spot the conversation still in progress. To track down Friday's discussion, he can also use the **Session history** button, which exists to find a past conversation. The conversation with Claude is read in the chat panel, which the extension displays either in an editor tab or in a sidebar.